A script that manages members of a Console or API organization cannot make anyone an `admin`, because that role is not assignable through the API. What it can set is `billing`, `claude_code_user`, `developer` or `user`. These four are the `role` values that the Claude API's beta Update User endpoint, `POST /v1/organizations/users/{user_id}`, takes for Console and API organizations.